Two fixes exist for a Claude Enterprise MCP tunnel install that has lost its certificate authority (CA): the engineer replaces the CA, or an Owner adds the same one again. The second must never be used when the CA's key could be exposed. Until one of them happens, the install's requests fail, and they do so from the moment of the CA's revocation.